Support tickets at a game-dialogue studio tool normally get ten business days. A developer setting up a queue for reports of possible misuse by client studios copies that deadline and plans to answer them by email.

Neither choice fits Enterprise Frontier Safeguards (EFS), in beta (Preview on Google Cloud). On Claude Models on Google Cloud (Google managed), when automated review finds possible misuse, a Safety Case appears in the platform's bucket under `gs://YOUR_BUCKET/review-cases/`. The platform has 7 calendar days to respond, or Anthropic may take action.

The response has two steps. The team investigates the Safety Case, then saves a response file in the same bucket:

```
gs://YOUR_BUCKET/review-responses/CASE_ID.json
```

`CASE_ID` is the value of the Safety Case's `id`. The developer resets the queue's deadline to seven calendar days, with weekends counted.